**Q: We built our own skills and plugins, and lately they look underreported in the Claude Enterprise Analytics API. There's also a plugin called "third-party" that nobody here made. What changed?**

This follows from the session counting change for Chat and Cowork unified announced November 20, 2026. For chats that the change reached, the API does not get the names of some skills and plugins that Anthropic did not make, such as your own. Three endpoints are affected:

- **List User Activity:** `distinct_skills_used_count` can leave out these skills, so its total across the `chat` and `sessions` objects can be lower.
- **Get Skill Usage:** spend for these skills can omit those chats. `estimated_overage_spend` can be lower, and `attributed_list_price` can be lower or `null`.
- **Get Plugin Usage:** these plugins can appear under the `plugin_name` value `third-party`.